Watching which instruction files Claude Code loads is possible with a hook, but vetoing those loads through the same hook is not. The event tied to `CLAUDE.md` and `.claude/rules/*.md` loading runs asynchronously, offers no blocking, and gives the handler no decision control, because its purpose is observability. That event is `InstructionsLoaded`.